A bug report lands on Oleg's desk: a user of his support bot cancelled a long request, typed a new question, and was shown output belonging to the cancelled request. His code, which uses `ClaudeSDKClient` from the Python Agent SDK, contains this fragment:

```python
await client.interrupt()
await client.query("Just say hello instead")
async for message in client.receive_response():
    print(message)  # the interrupted task's messages
```

Sending a new query immediately after `interrupt()` and calling `receive_response()` only once returns the interrupted task's messages, not the new query's response. `interrupt()` leaves the message buffer intact, and `receive_response()` stops at the first `ResultMessage` it reaches, which is the interrupted task's. Oleg needs a draining loop before the new query:

```python
await client.interrupt()
async for message in client.receive_response():
    pass  # drain

await client.query("Just say hello instead")
async for message in client.receive_response():
    print(message)  # the new response
```

Both fragments belong inside an `async with ClaudeSDKClient() as client:` block in an async function.